To let a lead Claude API agent delegate code review to an agent defined in a neighboring file, name that file in the lead's frontmatter:

```yaml
multiagent:
  type: multiagent_20261001
  subagents:
    type: enabled
    predefined_agents:
      - ./reviewer.md
```

`ant apply` replaces the path with the real ID. Check the `ant` CLI version first: 1.40.0 is the minimum for paths in two fields, `multiagent.workflows.predefined_agents` and the one used here, `multiagent.subagents.predefined_agents`.